Programmers of a film festival use an agent to track submissions. Before next year's round, the developer wants its notes reorganized with emphasis on the jury's tastes, the eligibility rules left word for word, and a consistent layout throughout.

All three wishes belong in the optional `instructions` field of a Claude Managed Agents dream (`Instructions` in C# and Go). Dreams, in research preview on the Claude API, produce a reorganized memory store from an existing store and past sessions. The field is applied throughout the pipeline: it influences what is read closely, what is merged or dropped, and how the output store is structured. As a Python argument to `client.beta.dreams.create`:

```python
instructions="Focus on jury preferences; keep the eligibility rules unchanged; group entries by film category.",
```

Focus areas, content to preserve and store-wide conventions are the high-level guidance the field is meant for.